**Replacing a hand-built status doc, deck, or one-pager**

A person who keeps assembling the same kind of status doc, team deck, or one-pager manually can have Claude produce the first version and then refine it. Asking for the deliverable itself, as in "Turn these meeting notes into a five-slide deck for my team meeting," yields an editable output next to the chat. Claude calls this output an artifact. The design, deck, and doc experiences behind these deliverables are for paid plans, with admin enablement required on Team and Enterprise.